Domain lists on the agent toolset in Claude Managed Agents (beta), meaning the `allowed_domains` or `blocked_domains` value of a `web_search` or `web_fetch` entry, face two constraints that are absent from the Messages API. One concerns size: each list is capped at 64 domains. The other concerns characters: every domain must be ASCII. By comparison, the Messages API accepts Unicode domain entries, although it recommends against using them.